Seconds after a long tau2-bench sweep was kicked off through an agent's shell tool, a researcher sees the message "background task completed." Dozens of runs could not have finished so quickly, and he is puzzled.

The eval-audit-and-sweep skill from Anthropic's "Picking the Right Model" workshop warns about this trap. It says not to start the runner from a shell-out tool with this command:

```bash
nohup python sweep_runner.py > out &
```

The trailing `&` makes the shell fork and return exit 0 right away. The tool reports that exit, so the completion notification arrives the instant the sweep starts, and it can look identical to a real completion. The skill's preferred launch is the harness's native background option, `run_in_background: true` on the Bash tool.